**My notes from last year say that changes to admins can't be scripted on Claude Console. Still accurate?**

Those notes need an update. On January 7, 2027, the Admin API gained the ability to manage admins in most Claude Console organizations. The word "most" matters, since the change didn't cover every organization, so confirm that yours is included before you build a script around it.

A second change landed on the same day and is worth knowing if you automate organization tasks. By default, API keys could no longer perform sensitive actions, such as inviting members, in a Claude Console organization.